Before switching a university department's Claude Enterprise organization to group-driven roles, Kwame sorted all the staff into directory groups but left out two long-serving Admins and one Owner. He assumed that people with elevated roles would be left alone.

They would not be. Kwame is enabling SCIM group mappings, where SCIM directory sync (Enterprise plans, not Team plans) provisions users and assigns roles according to group membership in the Identity Provider (IdP). Owners and Admins are subject to SCIM reconciliation like other members: each must be in an IdP group mapped to a role, or they will be removed once SCIM group mappings are enabled. The only exempt account is the organization's single Primary Owner. Kwame should add all three people to role-mapped groups in the IdP, check the mappings under User provisioning in Organization settings > Organization and access, and click "Save changes" afterward.